One database column called `cloud_account` holds whatever clients send to a bike-share complaint-triage service. It worked for the first city operator, which uses AWS. The second uses Google Cloud, and a single value turns out to be too little.

Both operators will hold their own bucket through Enterprise Frontier Safeguards (EFS) on Claude Platform, and the identifier that each supplies depends on the cloud:

| Storage | Account details from the customer |
|---|---|
| Amazon S3 | AWS account ID |
| Google Cloud Storage | Google Cloud project number and project ID |

Google Cloud needs both values, so the developer gives the record two fields for it. Whichever cloud the operator uses, it also sends a new bucket name and the bucket's region.